Omar leads a platform team whose services and shared libraries all live in one repository. With a code intelligence plugin enabled in Claude Code, he keeps seeing complaints that imports of the team's own internal packages can't be resolved, although the code builds. He has been hunting for a Claude Code setting to correct this and worries that Claude will be blocked from editing those files.

These are false positive diagnostics. In a monorepo, a language server that isn't configured for the workspace can report unresolved imports for internal packages. The reports come from the language server, the separately installed binary that the plugin connects to.

There's nothing to fix on the Claude Code side, so Omar can stop searching its settings. The diagnostics also don't stop Claude from editing code.